**We run Zoom Video SDK sessions and are adding RTMS. My understanding is that this takes its own key and secret from the Video SDK app. Have I got that right?**

You have. For Video SDK RTMS mode, the RTMS reference in the partner-built Zoom plugin for Claude (anthropics/knowledge-work-plugins) requires two variables. `ZOOM_VIDEO_SDK_KEY` is used for RTMS with Video SDK sessions, and `ZOOM_VIDEO_SDK_SECRET` is used for Video SDK session authentication and signing. Both values are found in Zoom Marketplace, under the Video SDK app credentials.